**Is there a built-in way to tag a Claude Code plugin release? What format?**

Yes. Open your shell in the plugin's directory and run:

```bash
claude plugin tag
```

The command creates a git tag in the form `{name}--v{version}`, with two hyphens and a `v` between the plugin's name and its version. For a plugin named `deploy-helper` at version 1.4.0, the tag is `deploy-helper--v1.4.0`.

To send the tag to the `origin` remote as well, add the `--push` flag:

```bash
claude plugin tag --push
```

Tagging matters when other Claude Code plugins declare a version range on yours, since those ranges resolve against git tags.